A memory's ID, in the form `mem_...`, is the value you pass to retrieve, update, or delete that memory in a Claude API memory store (beta). A memory is a text document at a path inside the store, and that path can change. The ID stays the same when it does, so a saved ID continues to point at the same memory afterward.